**Finding which formats a Slides deck, Drawing or script can become**

To check export formats at run time, a client of the Google Drive API v3 calls `GET /about?fields=exportFormats`. The static list in the google-drive-api skill of Anthropic's claude-tag-plugins says a Slides deck becomes a .pptx through `application/vnd.openxmlformats-officedocument.presentationml.presentation`, or else `application/vnd.oasis.opendocument.presentation`, `application/pdf` or `text/plain`. A Drawing becomes an image through `image/png`, `image/jpeg` or `image/svg+xml`, or a PDF through `application/pdf`. An Apps Script project has a single target, `application/vnd.google-apps.script+json`. Each conversion runs through the `files.export` endpoint.